Text configured at several levels for an @Claude session is joined together at runtime, one level after another. Whatever the org-level agent sets is placed at the start. The workspace agent scope's text is next, the channel agent scope's text follows it, and the sequence ends with the addendum of each identity profile bound to the session. This is the concatenation order for custom instructions, the free text added to Claude's system prompt, as documented in the claude-tag-troubleshoot plugin's `config-guide` skill.